The scheduled callback channel is one of the launch cases in the Zoom Contact Center Android SDK lifecycle guide, which ships with the partner-built Zoom plugin in Anthropic's knowledge-work-plugins repository. A `ZoomCCItem`, the object passed to the service at initialization, can carry either `entryId` or `apiKey`. For scheduled callback, the guide says to initialize with `apiKey` and then call `fetchUI()` to launch.

```
service.init(item)
fetchUI()
```